**Q: Do I need to hook up PubMed and ChEMBL by hand after adding the life sciences plugins in Claude? I'm on Max, but my colleague is on our company's Enterprise plan.**

On a Pro, Max, or Ultra plan, Claude connects them for you. When you add **Claude Science: Life sciences**, Claude connects the PubMed, bioRxiv, Clinical Trials (for ClinicalTrials.gov), and ChEMBL connectors, provided two settings are on: **Create and edit files** and **Use the internet while making files**.

Your colleague's case depends on an Owner. On Team and Enterprise plans, Claude can connect these connectors for members when an Owner turns on **Claude Science: Life sciences**. A connector is what lets Claude use an outside service such as PubMed.